An editor's fact-checking agent stopped partway through a long manuscript, and she fears the work so far is lost. The run had a spending limit, and several helper agents were working on chapters in parallel.

When a Claude Managed Agents session reaches its budget cap, it goes `idle` with `stop_reason: budget_reached`. History and sandbox are both kept, so the progress is still there. To resume, she either raises the budget or removes it by setting it to `null`. Removal is one-way, so raising it is the choice if she still wants a ceiling.

The helpers all counted against the same limit, because one cap is shared by all multiagent threads in the session. If she later runs this job from a deployment, the deployment copies its budget onto each run.